A platform engineer has tuned automatic compaction for her team's Claude Code sessions with a percentage override. The team works in Anthropic-hosted cloud sessions, and she wants to know which parts of a session obey the value she set.

The setting is `CLAUDE_AUTOCOMPACT_PCT_OVERRIDE`, and Claude Code 2.1.323 narrowed its reach in Anthropic-hosted cloud sessions. The main conversation still follows it, so her value keeps working there. It stopped applying to auto-memory extraction. It also stopped applying to the `/btw` command, though only in some sessions.

When she writes up the team's configuration, she can record three cases for these cloud sessions: the main conversation follows the override, auto-memory extraction does not, and `/btw` does not in some sessions. The changelog limits this change to sessions hosted by Anthropic.